**What kinds of mistakes does the lead-triage skill in Anthropic's Small Business plugin try to head off?**

The lead-triage skill, part of Anthropic's Small Business plugin in the `anthropics/knowledge-work-plugins` GitHub repository, has a gotchas reference file that names four pitfalls. The first is an ambiguous "pipeline" request that triggers full lead scoring when the owner only wanted a status check. The second is stale engagement data that inflates a lead's score. The third is existing customers turning up in the lead list. The fourth is proposing calendar slots that conflict with events the owner already has booked. Each gotcha comes with a short reason why it matters, a bad example and a good example.